Darnell is a site reliability engineer who looks after his company's self-hosted runner for Claude Code. His monitoring script runs on the same machine as the runner's orchestrator, and he wants to name the local address as the host for the pages that report status and numbers.

Claude Code 2.1.334 added an option for this to the orchestrator of the self-hosted runner:

```
--health-host 127.0.0.1
```

The option is for the orchestrator's health and metrics pages, so it applies to both kinds of page that Darnell's script reads. The value `127.0.0.1` is the loopback address, which refers to the machine itself. Darnell passes the option to the orchestrator, and he needs version 2.1.334 or later for it to be available.